Rashid rewrote his skill for producing quarterly marketing reports. The old and new versions both pass every check in his test suite, yet the reports read differently. He prefers the new one, and he suspects that is because he just wrote it.

Blind comparison is the Agent Skills evaluation technique for comparing two skill versions. Rashid presents both outputs to an LLM judge without revealing which came from which version. The judge scores holistic qualities (organization, formatting, usability, polish) on its own rubric, free from bias about which version "should" be better.

This complements assertion grading, where each verifiable statement about the output is marked PASS or FAIL. Two outputs might both pass all assertions and still differ significantly in overall quality. Rashid keeps his assertions and adds the blind comparison for the differences they don't capture.